**How to report token usage per claude.ai Project**

Claude Enterprise organizations can break usage out by Project with the Claude API's beta endpoint `GET /v1/organizations/analytics/usage`. Use an API key with the `read:analytics` scope or an Admin API key. Organizations with HIPAA readiness enabled get a 400 error from this endpoint.

1. **Confirm access to the dimension.** `claude_project_id` is for Claude Enterprise only. Where the organization can't use it, grouping or filtering by it returns a 400.

2. **Remove RBAC group parameters.** Grouping by Project can't be combined with `group_by[]=rbac_group_id` or the `rbac_group_ids[]` filter.

3. **Fit the range to the bucket width.** When the grouping is only `claude_project_id`, only Project tags, or both, `time_bucket_width` "1h" allows at most 3 days and "1m" at most 6 hours. This hourly request spans exactly 3 days:

```
GET /v1/organizations/analytics/usage?starting_at=2026-03-02T00:00:00Z&ending_at=2026-03-05T00:00:00Z&time_bucket_width=1h&group_by[]=claude_project_id
```

4. **Tighten the request before adding another dimension.** Pairing the Project or a Project tag with any other dimension needs daily buckets or none, an `ending_at`, and a range of at most 3 days.

5. **Check which key is calling.** A parent organization's API key can group by `claude_project_id` only with daily buckets or none. It can't group by a Project tag, and it can't pair Project grouping with another dimension.

6. **Expect IDs.** Rows show values like `claude_proj_...` or `chan_...`, never the Project name.

7. **Keep the null rows.** The field is null for usage outside a Project, for products that don't record one, for most usage from before Project IDs were captured, and for some usage that had no Project assigned when it ran.